**Troubleshooting: `ant` ignores my login profile**

*Symptom.* You ran `ant auth login`, the browser flow succeeded, and yet commands from `ant`, Anthropic's command-line client for the Claude API, authenticate with some other credential.

*Likely cause.* An old `ANTHROPIC_API_KEY` or `ANTHROPIC_AUTH_TOKEN` is still exported in your shell. No authentication mistake with `ant` is more common. Either variable outranks every profile, a profile being the named settings and tokens that a login stores on disk. The single exception arrived in `ant` 2.17.0, where a profile passed with the `--profile` flag beats the variables.

*Confirm it.* Look at stderr, where `ant` prints a note about the override. Then ask which credential source won:

```sh
ant auth status
```

*Fix.* Remove the variables from the environment. To do that for one command only, wrap it in `env -u`:

```sh
env -u ANTHROPIC_API_KEY -u ANTHROPIC_AUTH_TOKEN ant models list
```

*A fix that fails.* Blanking the variable looks equivalent but is not:

```sh
ANTHROPIC_API_KEY="" ant models list
```

An empty `ANTHROPIC_API_KEY` keeps its place in the precedence order, so `ant` authenticates with an empty key and never reaches the profile. Only an unset variable gives up its slot.

*If the profile wins and authentication still fails.* A profile that used to work may hold an expired refresh token. These tokens have a hard expiry, and regular use does not push it back. Run `ant auth login` again before you investigate anything else.